**Q: My backend job calls an MCP server overnight and nobody is around to click through a login. Was anything ever proposed for that?**

Yes. The Model Context Protocol (MCP) proposal SEP-1046, created on 2025-07-23, addressed this situation. It recommended amending the MCP authorization specification to list the OAuth client credentials flow as an allowed flow. The stated purpose was to enable machine-to-machine scenarios, meaning cases where no end user is available to complete interactive authorization, which matches your unattended job. SEP-1046 is now Final and kept as a historical record of the accepted design, so confirm the exact requirements against the current MCP specification and its changelog before you build the job's authorization.